**The quick first pass and its subset**

The quick first pass is the opening run over model x effort x thinking configurations in a measured latency search, which weighs speed changes to a Claude API workload on an eval. It uses a subset of the eval's tasks, fixed in the decision rules written before the first comparison. The subset has three properties: it is stratified, it is large enough for the latency percentile chosen as the metric, and it keeps the hardest tasks.